**I was about to put `await` in front of `client.messages.stream(...)` and loop over it. A reviewer says that's not how Claude's Python helper is used. What's the right shape?**

Your reviewer is correct: in the Anthropic Python SDK this helper is a context manager, entered with `async with` on the async client.

```python
import asyncio
from anthropic import AsyncAnthropic

client = AsyncAnthropic()


async def main() -> None:
    async with client.messages.stream(
        max_tokens=1024,
        messages=[{"role": "user", "content": "Say hello there!"}],
        model="claude-opus-5-6",
    ) as stream:
        async for text in stream.text_stream:
            print(text, end="", flush=True)

        message = await stream.get_final_message()
        print(message.to_json())


asyncio.run(main())
```

Inside the block, `stream.text_stream` yields the text as it arrives. `await stream.get_final_message()` returns the final message, and `message.to_json()` makes it printable.